A math tutoring service displays Claude's reasoning to students next to each calculator lookup. In one session the reasoning panel goes quiet partway through a response, and the output allowance seems tighter than the visible text would explain.

One possible cause lies in strict tool use on the Claude API, where `strict: true` on a tool definition makes Claude's inputs follow its JSON Schema. A strict call might not match the schema, or might name a client tool absent from the request. Such a call can affect what follows in two ways related to thinking. Thinking that the response doesn't return can count toward the output token limit. The response might also include no further thinking blocks.

The tutoring interface should cope with thinking blocks that stop appearing, and the developer shouldn't estimate the remaining output allowance from returned text alone.